Nobody at a small catering company can say whether their menu-proposal generator still writes good proposals after a speed tweak, because quality has always been judged by whoever happened to read the output. The app calls the Claude API, and two proposed latency patches sit unmerged for that reason.

What the project lacks is an eval, a test that shows whether answer quality held after a change. This subcommand builds one for a project that has none:

```
/claude-api build-eval
```

With the eval in place, each patch can be judged on both required counts: the eval shows quality held, and a measurement shows the wait fell on this workload. When `/claude-api latency-optimize` finds no eval, it says so once, offers `/claude-api build-eval` once, and on a yes carries on with building it in the same session.